**Running Claude Code on your server, VM or dev container**

Code that lives on your own server, a cloud VM or a dev container can be worked on where it is, with Claude executing on that remote machine. The Code tab of Claude Desktop offers this through the SSH environment, selected when a session starts. If Desktop disconnects, a task in progress can carry on. An expired sign-in can still halt it when you use a Claude account.